Trimming her Claude Code setup, Elif scrolls through `/plugin`, spots an analytics entry, disables it, and assumes all analytics have now stopped.

Only part of them has. The entry is `cc-plugin-telemetry`, a built-in mod, meaning a plugin that ships with Claude Code and runs inside it. It sends the analytics records that some mods log, such as built-in ones, and it is on wherever Claude Code's own analytics are on. Disabling it in `/plugin` stops the mod but leaves Claude Code's own analytics on. To stop both the mod and those analytics, Elif sets `DISABLE_TELEMETRY`.

The mod is listed on the **Built-in** tab of `/plugin`, or the **Installed** tab before v2.1.333. `disableAllHooks`, `--bare`, and `--safe-mode` don't stop it, because they apply to installed mods and not built-in ones.